When commands beginning with `!` fail in a Claude Desktop SSH remote session on a host that requests one-time codes, a terminal tab is the place to run them. The failure occurs where the host also allows only one session per connection, which `sshd_config` expresses as `MaxSessions 1`. On that kind of host, each sign-in made for the connection or for opening a terminal tab prompts the user for a code.